Six weeks into her first job, a graduate developer has an editor that suggests the rest of each line she types, yet she still spends most of the day working out what an inherited service does. Satispay, the Italian payment network, saw this mismatch, according to Anthropic's case study. Its earlier experiments with autocomplete-style AI coding tools stayed in pockets and never addressed the real gap. Much of the work was maintenance and incremental development, so early-career engineers spent more time reading than writing. Satispay's Chief Technology Officer, Fabio Rapposelli, put it this way: "A junior engineer facing an unfamiliar service needs help understanding the system, not help finishing a line of code." Satispay later adopted Claude Code, which its engineers used, among other things, to navigate unfamiliar parts of the codebase.